**Q: We run services in C#, Java, Go, and PHP. What does each one need to get typed results out of a Claude message thread?**

All four set the structured output format when the message thread helper is created, and no later turn can alter it. Message threads are in beta on the Claude API. The parsing mechanics differ:

- **C#:** create the helper through `client.Beta.Messages.Thread<T>(...)`.
- **Java:** create it with `thread(...)` and `outputConfig(MyClass.class)`.
- **Go:** point `Params.OutputConfig.Format.Schema` at a struct, and `Send` unmarshals the result into it.
- **PHP:** name a model class in `outputConfig`, and `send()` sets `parsed` on the response's text blocks.

The `thread.parse(...)` method is the route for Python and TypeScript.